A login entered during one Claude Cowork task doesn't disappear when that task ends. If a user signs in to a site in the side panel of Claude Desktop, Claude can use that signed-in site in later Cowork sessions on the same computer. This saves repeated sign-ins, and it also calls for care in choosing sites, above all those dealing with money or personal information. The logins are remembered in the built-in browser, Cowork's own browser inside the desktop app.